Activity records in a Claude organization can be read by a program, and so can the chats and files held in Claude Enterprise. Claude Platform provides both abilities through the Compliance API, which a Claude Enterprise organization uses to read records for audits. Where a company has a parent organization holding linked organizations, this API is turned on once for the parent and applies to every linked organization.